Delete is the Files API operation on Claude Platform that removes a file, and it identifies the target by the file's ID. Over HTTP it is a `DELETE` request to `/v1/files/{id}`. The TypeScript SDK wraps the same request in a beta method that takes the ID as its argument. In Claude Managed Agents, this is one of the operations for managing files that were uploaded as session resources.

```ts
// DELETE /v1/files/{id}
await client.beta.files.delete(id);
```